**Q: If the backend has no data for a metric, the commerce-agents merchant agent is supposed to fill in a reasonable estimate, right?**

No. The `performance-insights` skill in Anthropic's anthropics/commerce-agents repository tells the merchant agent to report a series the backend does not hold as unavailable, and to say which question that leaves open. It names three signs of such a series: an error, an empty series, or a different metric name than the one requested.

Figures worked out from data that did come back are handled differently. The agent may derive a run rate, a shortfall, or a sell-out date at the current pace, and the skill says to show each such figure with its inputs beside it.